No prompt edit moves the score of a genealogy research agent built on Claude. It is supposed to read a family-tree file before answering, yet eval results look identical to having no file at all, and the developer starts to suspect that the task is beyond the model.

A flat result like this may be a wiring fault: the file might never reach the agent during eval runs. The `/claude-api hillclimb` workflow, which improves an app through repeated change-and-rescore rounds, treats a score as untrustworthy until the mechanism behind it is proven. That holds for a file the agent should read, a tool it should call, or a memory store it writes to. The proof is a one-off probe, run before round 1, showing that the mechanism takes effect end-to-end. The developer confirms that the family-tree file is truly read in the eval before concluding "the model can't do this."